**Reading `key` and `zoom` inputs in computer use**

*Two calls showed up in my logs from Claude's `computer_toolset_20260801` toolset and I'm not sure how to execute them. One has a repeat count, the other four numbers. What do they mean?*

The first is the `key` action. This input means press Tab four times:

```json
{ "text": "Tab", "repeat": 4 }
```

`text` names the key or combination, and `repeat` is optional, from 1 to 100, defaulting to 1.

The second is the `zoom` action:

```json
{ "region": [100, 200, 400, 350] }
```

It asks to inspect that part of the display at full resolution. The numbers are `[x0, y0, x1, y1]`, so the top-left corner is (100, 200) and the bottom-right is (400, 350), in the pixel space of your full screenshots. Capture only that region and return it as an image.